A ski-resort operator licensing a booking concierge has told the vendor it will keep the storage bucket and encryption key for its retained Claude conversations under its own control. Every other client shares the vendor's bucket and key.

The vendor is a platform, a company serving Claude to its own end customers from a Google Cloud project. It uses Enterprise Frontier Safeguards (EFS) on Claude Models on Google Cloud (Google managed). EFS is in beta, which Google Cloud calls Preview, and it stores retained prompts and responses in a Cloud Storage bucket.

EFS allows an end customer to hold the key and bucket. The vendor attaches them to the resort's user profile, the per-customer record whose ID accompanies each request, using the data controls API, also in beta. Before making any call, the vendor asks its Anthropic account team for the full steps.